**While reviewing a pull request that adds client-side fallback to our Claude app, I noticed something called "fallback state." What is it there for?**

It handles the turns after a refusal. When the requested Claude model declines and a fallback model answers, the conversation should continue on the model that answered, and in client-side fallback on Claude Platform the fallback state is the piece that makes this happen.

As an example, if Claude Opus 5.5 refuses a message and `claude-opus-5` responds, the fallback state keeps the user's next message on Claude Opus 5. Server-side fallback reaches the same result with a different mechanism, sticky routing, so that isn't the thing to look for in a client-side setup.